**Troubleshooting: a Claude Opus 5 review bot leaves very few comments**

*What you see.* An automated pull request reviewer built on Claude Opus 5 returns only one or two findings on changes where the team expected more.

*First check: the wording of the prompt.* Search the review prompt for phrases such as "be conservative" or "only report high-severity issues." Claude Opus 5 might take such an instruction literally and report less as a result.

*Fix.* Split the job in two. Ask Claude Opus 5 to report everything it finds, then filter those findings in a separate pass. This suits how the model reviews code. It has high recall, meaning that each pass catches real bugs at a high rate, and high precision, meaning that the additional findings are mostly real issues and not false positives.

```text
Review this change and report every issue you find.
The findings will be filtered in a later step.
```

*Second check: whether effort is being blamed wrongly.* Effort is the parameter that controls how much the model thinks. A team that runs its bot at `low` or `medium` may suspect the setting, but the review accuracy of Claude Opus 5 holds at lower effort. Those two levels give strong quality for a fraction of the tokens and latency of higher settings, and they are the primary control for token cost and response time wherever quality holds.

*Resulting setup.* Keep a fast pass at a lower effort level at review time, and schedule a more thorough pass for later. Confirm on your own evals that quality holds at the level you pick for the fast pass.